**Q: I assume the rule about narrowing aging reports applies to Xero as well as QuickBooks in the Small Business plugin's report-builder skill. Correct?**

Correct. In Anthropic's Small Business plugin, the report-builder skill gets accounts receivable (AR) aging for Xero from `get_aged_receivables`, under the same aging-constraint rules as QuickBooks. Those rules call for narrowing arguments such as a top-N cap, a minimum number of days overdue and a minimum balance.

The other Xero mappings are short. Revenue, expenses and net income by period come from `get_profit_and_loss`, and accounts payable (AP) comes from `get_bills`. The Xero organisation record supplies the base currency and the financial year, so period references resolve against the business's own year end.